A row with no user name and the type `individual` can appear in the Claude Console among an OAuth app's active connections. It sits in **Linked customers** on the **Overview** tab, which covers active connections of all types and is reached with the Admin role by opening the app from platform.claude.com/customers/oauth-apps. Such a row represents a lasting link between the app and one user's Claude account, known in the Sign in with Claude beta as a sign-in connection.